# Making a plugin work with no download step

Rosa wrote a small JavaScript MCP server that uses two libraries. She wants her plugin to run without installing anything, so she committed the entire `node_modules` folder into the plugin.

For the Claude plugin directory, that is the wrong way to avoid an install. The code should ship in the plugin as source or as a bundled file, not as `node_modules`. The developer portal's validation blocks a `node_modules` folder beside `package-lock.json`.

Rosa removes the folder, bundles her server into one file, and starts it with `node ${CLAUDE_PLUGIN_ROOT}/server.js`, using the variable Claude Code sets to the plugin's installation directory. The ordinary file limits still apply to what she ships: the version is held for a reviewer unless every file other than images and fonts is under 256 KiB and the plugin has 512 files or fewer.